**Helm, rights and release for the `v1beta1` move**

Helm 3, or Helm 4 at version 4.1.1 or later, is the tool requirement for moving self-hosted Claude Managed Agents sandboxes on GKE to the Agent Sandbox `v1beta1` API. Three more conditions apply. The person running the move holds cluster administrator rights, the server already runs the latest release, and that same release's archive is at hand with its images pushed. Automated sync, Argo CD's for example, is also turned off until its source matches the changes.